`claude-3-opus-20240229` is the model ID of Claude Opus 3. Anthropic announced its deprecation on June 30, 2025, which kept the model functional but withdrew the recommendation to use it. The retirement date was January 5, 2026, and it applied to Anthropic-operated platforms, the Claude API among them. Requests to a retired model fail, so any remaining use of this ID needs updating. Anthropic's recommended replacement for Claude Opus 3 is `claude-opus-4-8`.